A law firm that wants a DPA and a commitment that client material won't train AI models should confirm which terms govern its Claude access. Both protections belong to Anthropic's commercial terms, which Anthropic regards as the baseline expected of legal technology. The no-training rule applies by default and covers content from the API, the Claude Platform, and Team and Enterprise plans. Whether this satisfies a firm's confidentiality, privilege or regulatory obligations is for the firm's own counsel to decide.